**Does the ZDR status for Claude's self-hosted sandboxes touch `/v1/environments`, or is it only about `/v1/sessions`?**

It touches both, plus one more. For self-hosted sandboxes in Claude Managed Agents (beta), the zero data retention (ZDR) status applies to three endpoints:

```text
/v1/agents
/v1/sessions
/v1/environments
```

The status on all three is the same: not eligible for ZDR, except for self-hosted Managed Agents under Legacy ZDR. It's natural to think of sessions first, because sessions are stateful resources whose transcripts persist until you delete them. The agents endpoint and the environments endpoint are covered as well, though, including when the environment is a `self_hosted` one served by a worker process on your own infrastructure.